**Q: In the close-month HTML table, a "warn" pill marks a row that is unresolved, correct?**

That's not quite right. The close-month skill in Anthropic's Small Business plugin uses warn for items that were skipped, and it uses critical for unresolved ones. In the skill's HTML artifact, the reconciliation and the flagged items are laid out as a table, and every row has a status pill, a small label showing the row's state. There are three values:

- good: the item is reconciled
- warn: the item was skipped
- critical: the item is unresolved

The skill also specifies that the amounts in this table use tabular-nums styling.